Claude for Microsoft 365 is presented to legal teams as a way of working with Claude inside Word. Anthropic's Claude for legal teams page (claude.com/solutions/legal) introduces it with the line "Word is where legal work gets done." It lists three tasks that Claude handles without the user leaving the document: full redlining with tracked changes, document comparison, and MSA-scale review, where MSA refers to a master services agreement.